A video-captioning product builds its Claude clients for several clouds from one shared TypeScript options object full of credentials. After moving to the TypeScript SDK v1 and the matching v1 platform packages, some clients throw an `AnthropicError`.

In v1, a platform client takes only its own platform's credentials. The AWS, Bedrock and Foundry clients and `AnthropicVertex` throw an `AnthropicError` for a credential option they don't authenticate with, as `AnthropicGoogleCloud` already did. The developer splits the shared object per platform, using each constructor's doc comment, which lists the options it rejects.

Two more changes touch this code. On the AWS and Bedrock clients, `apiKey: null` now clears the key, so the client signs with AWS credentials. `AnthropicBedrock` also stores its key in `client.apiKey`, so a startup check that read `client.authToken` under v0 has to read `client.apiKey`.